Finding out which Slack users account for Claude Tag channel spend takes something other than the pages in claude.ai, which break spend down by channel and not by person. Organizations on a Claude Enterprise plan have a route to those numbers through the Analytics API. It assigns Claude's channel work to the individual Slack users and lets the organization pull channel spend per user.